A researcher in a lab's channel wants Claude to stop replying unless someone tags it. She assumes only IT can change that and starts drafting a ticket.

She may be able to do it herself. On a Claude Tag channel's settings page, opened with the Configure link under any Claude reply, there is a Respond automatically setting that controls whether Claude replies without being tagged. By default, anyone in the channel who is a member of the Claude organization can edit that setting, along with the channel instructions (the rules a person writes for the channel).

The exception is that an admin can make the page read-only for members. If the researcher opens the page and finds it locked, the next step is to ask whoever manages Claude Tag for her channel to make the change.